More than 12 million meals went out through partner agencies, mobile distributions and pantries in one Texas county during the 12 months preceding a Claude customer case study. The work was done by 46 staff members and over 10,000 unique volunteers, in a county where about 120,000 people are food insecure. The organization behind these figures, as the case study reports them, is Montgomery County Food Bank, which serves Montgomery County, Texas, and uses Claude for Nonprofits.